**When a self-hosted Claude Managed Agents server reaches its connection cap, what does the next client experience?**

It waits. Once the server holds as many open connections on `server.addr` as `server.max_connections` (`CMA_SERVER__MAX_CONNECTIONS`) allows, a new connection is held up until another one closes or its own client gives up.

That waiting matters because of what counts toward the cap: event streams, worker polls, and health probes all do. On Kubernetes, the kubelet restarts a pod whose probes wait too long, so a cap set too low can end in a pod restart.

There is no cap unless you add one. The default value is `0`, which means no limit.